**My database lookup tool sometimes throws an exception. Should I end the conversation there, or send Claude an empty result?**

Do neither of those. When a user-defined tool (one your own code executes for the Claude API) fails, you still send a `tool_result` back, with this flag set on it:

```json
"is_error": true
```

Provide an informative error message along with the flag. For a `search_database` tool, a message such as "No table named orders_2023 exists" says what went wrong, while an empty result says nothing about the failure. Given the flag and the message, Claude will typically acknowledge the error and then either try a different approach or ask for clarification, so the conversation can carry on.